**Worked Example: Filling the "Address details" Tab**

In the TRES Finance plugin for Claude Code, the `tres-export-3rd-party-contacts` skill builds an enrichment tab named "Address details" with seven columns. The skill illustrates it with these rows:

| Contact Address | Network | Inflow Txs | Outflow Txs | Inflow USD | Outflow USD | Total USD |
|---|---|---|---|---|---|---|
| 0xABC... | EVM | 142 | 38 | 1,240,500 | 890,200 | 2,130,700 |
| KT1Xyz... | Tezos (contract) | 6 | 0 | 40,144,631 | 0 | 40,144,631 |
| TBmxn... | Tron | 23 | 5 | 340,100 | 52,000 | 392,100 |

Consider the `0xABC...` row. The counts 142 and 38 come from the results of `accountTxsSummary`, the TRES GraphQL query that returns unidentified addresses. The two USD figures are that query's fiat values. Total USD is their sum: 1,240,500 + 890,200 = 2,130,700. The Tron row works the same way, with 340,100 + 52,000 = 392,100.

Network is inferred from the format of the address, which is why an address beginning with `KT1` reads "Tezos (contract)". An address matching no known pattern would still receive a row, with Network set to "Unknown", because it is a valid counterparty regardless.

Suppose the query returned `0xABC...` a second time in another casing, as can happen with checksummed EVM addresses. The skill compares addresses in lowercase, so the two entries count as one, and the output preserves the original case.

A real export is sorted by Total USD descending. With these three addresses, the Tezos contract would come first, then the EVM address, then the Tron address.